**Q: Claude Tag needs to call AWS APIs. I assumed we'd have to store AWS keys in Claude. Is there another way?**

Yes. Set up an AWS role connection under Federated agent access, and no long-lived AWS credential is stored with Anthropic. AWS accepts Claude Tag's signed identity token through an IAM OIDC identity provider, then issues temporary credentials for a role whose trust policy names Anthropic's issuer and your organization. Choose this type when Claude should call AWS APIs under a role that you govern with IAM. Naming your organization in the trust policy is required: every Claude Tag organization's tokens come from the same issuer and share the same AWS audience, so only the subject check separates your tokens from another organization's.